A market-report generator sometimes cuts off mid-sentence, and the developer reruns the job by hand with a bigger output limit. The TypeScript SDK's tool runner, a beta helper for the tool-calling loop, can redo the cut-off turn from inside the loop. A truncated response has the stop reason `max_tokens`.

```typescript
const MAX_TOKEN_CEILING = 8192;

for await (const message of runner) {
  if (message.stop_reason === "max_tokens") {
    const current = runner.params.max_tokens;
    if (current >= MAX_TOKEN_CEILING) {
      break;
    }
    const doubled = Math.min(current * 2, MAX_TOKEN_CEILING);
    runner.setMessagesParams((params) => ({ ...params, max_tokens: doubled }));
  }
}
```

`runner` comes from `client.beta.messages.toolRunner(...)`, and the ceiling of 8192 is the developer's own choice. Because `setMessagesParams()` flags state as modified, the truncated message isn't appended, and the next iteration repeats the same turn with the larger budget. Other turns leave state alone, so the runner appends automatically as usual.